Mei is writing a note-taking tool and needs to sort what pours in from a Zoom meeting into sound, camera pictures, shared screens, spoken text and typed chat. The manual WebSocket example in the RTMS skill of the partner-built Zoom plugin (anthropics/knowledge-work-plugins) shows that every message on the Zoom RTMS media WebSocket, the data connection, is labelled by `msg_type`.

First her client sends 3, DATA_HAND_SHAKE_REQ, the media handshake that carries her media params, and the server replies with 4, DATA_HAND_SHAKE_RESP. Data from the server then arrives under five numbers: 14 is MEDIA_DATA_AUDIO, 15 is MEDIA_DATA_VIDEO, 16 is MEDIA_DATA_SHARE for screen share, 17 is MEDIA_DATA_TRANSCRIPT and 18 is MEDIA_DATA_CHAT. Each number can route to its own handler, as in these two cases from the example:

```javascript
case 17:  // MEDIA_DATA_TRANSCRIPT
  handleTranscriptData(msg);
  break;
case 18:  // MEDIA_DATA_CHAT
  handleChatData(msg);
  break;
```